**Continue requests: ordering rule for late results**

A continue request, which is any request after the first on a Claude Messages API message thread, carries async tool results like other new messages. That holds for running results and late results alike. Late results have an added position rule: they belong in the request's first message, ahead of any text in it. In another spot in `messages`, a late result can cause a 404 error or the `unexpected tool_use_id` error.